A real-estate listing tool's integration test is meant to pick up a single agent job on the team's own server and exit. The developer guesses at a method name, calls `worker.run_one()` on the Python SDK's `EnvironmentWorker`, and finds nothing there.

`EnvironmentWorker`, the class that executes tools for a self-hosted Claude Managed Agents environment, has no `run_one()`. Claiming a work item, meaning taking a job from Anthropic's work queue, happens in only two places: `.run()`, the always-on loop that continues until cancelled, and the mid-level poller.

Swapping in `.handle_item()` alone won't do, because it never polls and only services an item that has already been claimed. For one job, he lets the mid-level poller claim it and hands it to `.handle_item()`. Otherwise he starts `.run()` and cancels it when the test is finished.